A developer at a board-game publisher lets a rules-question agent call the forum's MCP server under its own identity. Weeks later he notices that early session transcripts are still there, and he asks what else he should know about the feature's terms.

He is using workload authorization grants (WAG) in Claude Managed Agents. Sessions are stateful resources, so their transcripts persist until he deletes them. The feature is not eligible for zero data retention (ZDR), with one exception: self-hosted Managed Agents under Legacy ZDR.

WAG is supported on the Claude API in beta, and organizations get it by requesting access. Raw HTTP requests, such as the one that adds a `wag` credential to a vault, carry the beta header:

```bash
-H "anthropic-beta: managed-agents-2026-04-01"
```